**`ssh devbox env` for finding a conflicting proxy or CA variable**

`ssh devbox env`, run in a terminal on your computer with your own host in place of `devbox`, lists the remote machine's environment variables. Use it when a Claude Desktop SSH session on a Linux remote machine keeps failing after you add proxy or CA variables to `~/.claude/settings.json`, or shows `The proxy setting isn’t a valid URL`. Another file may set the same variable, and its value can take precedence over the one in `settings.json`. If the output shows such a variable, change it where it is set, for instance in `~/.zshenv`, `/etc/environment` or `~/.bashrc` on the remote machine.